Going back to an earlier page of chats in the Claude Compliance API is possible only when the request is filtered to specific users with `user_ids[]`; queries across the whole organization have no backward paging and do not take the parameter for it. For a per-user query on the List chats endpoint (`GET /v1/compliance/apps/chats`), copy the `first_id` value from the latest response into the `before_id` parameter.